A business owner who asks for a report wants a decision, not a spreadsheet. That view sets the delivery order in Anthropic's Small Business plugin (repository anthropics/knowledge-work-plugins): Claude first writes a chat summary explaining the changes in the numbers and their meaning, and only then supplies the XLSX workbook as supporting material. Both are always produced, and a table dump never leads. The summary's layout comes from `reference/output_template.md`, and the skill that sets these rules is report-builder.